# Questions and answers about `ListRootsRequest` in MCP

**What is `ListRootsRequest`?**
It is the Model Context Protocol (MCP) type for the `roots/list` request. A root is a directory or file that a server can operate on, and this request is how the server obtains root URIs from the client.

**Is it still current?**
It is deprecated as of protocol version 2026-07-28. SEP-2577 is the reference for the deprecation, which also covers the two companion types, `ListRootsResult` and `Root`.

**How long does it stay in the specification?**
All three types remain for at least twelve months. That figure is a minimum, and the deprecated features registry is where the specification points for more.

**When does a server send it?**
The typical trigger is a need to understand how the file system is structured, or to reach specific locations that the client has permission to read from.

**What fields does it have?**
The schema defines two, shown here as a TypeScript-style interface:

```typescript
interface ListRootsRequest {
  method: "roots/list";
  params?: { _meta?: MetaObject };
}
```

**What does an example request look like?**

```json
{
  "id": "list-roots-example",
  "method": "roots/list"
}
```

**Can the server pass a directory filter in `params`?**
The schema defines no such field. `params` may be omitted altogether, and when present it holds only an optional `_meta`.

**Can the returned roots use any URI scheme?**
They cannot in version 2026-07-28, where each `Root` needs a `uri` that starts with `file://`. A future version of the protocol may relax this and allow other schemes.